**Owner's chat started out of Cowork: does it depend on the project?**

*The owner of a project we're retiring opened a chat from one of her Cowork sessions. It isn't filed under the project, so I figure Delete project can't reach it. True?*

That assumption is unsafe for a project in the new projects experience. If the Compliance API's Delete project call removes the Cowork session that the owner opened the chat from, the chat can stop taking messages, and you shouldn't rely on it remaining after the call. Being outside the project gives no protection, since affected chats can be in any project or none, and the response doesn't name them.

Export first: in your Claude Enterprise organization, call List chats with her ID in `user_ids[]` and no `project_ids[]`, then fetch the content with Get chat messages.